Replacing a forced tool call on Claude Sonnet 5.6 involves editing the tool definition as well as the prompt. Work through the tool's schema one object at a time, set `additionalProperties: false` on each, and revise the keywords, because only part of JSON Schema is supported in this mode. Response handling has to change too. Leave alone any tool that doesn't require the treatment, along with the browser use, computer use and MCP toolsets, since those toolsets don't accept the flag. The mode is strict tool use, switched on with `strict: true`.